**`BOOTSTRAP_PROMPT`: the code-only draft**

`BOOTSTRAP_PROMPT` is the first turn of threat modeling in the Claude Cookbook vulnerability detection agent (April 22, 2026, Python Claude Agent SDK). It has the agent read `canary.c`, the sample C target, and return a draft in the schema held by `TM_SCHEMA`, stating in section 5 what the code left undetermined. No file may be written yet.

```python
BOOTSTRAP_PROMPT = f"""\
You are bootstrapping a threat model from source code alone; no application
owner is available yet. Read `canary.c` in this directory and emit a draft
threat model in the schema below. Be explicit in section 5 about what you could
NOT determine from the code: those open questions are the agenda for the owner
interview. Do not write any files yet.
## Schema
{TM_SCHEMA}
"""
```